On Humanity's Last Exam (HLE), a benchmark of expert-written questions with exact answers, the time-matters sentence and elapsed-time clock did much of their work on outliers. Anthropic ran a single Claude Opus 5.5 agent at `medium` effort on the Claude API on September 24, 2026. Average time dropped 43% and average cost 37%, because a few very long questions were cut short. The typical question, meaning the median of per-question ratios, improved far less: 14% less time at 9% lower cost.